**Requiring a lookup, and not waiting on a slow one**

A support bot may have to run an order lookup every time instead of answering on its own. Making Claude call that specific tool, or a tool in general, is forced tool use. If the lookup takes a long time, the application can respond to the call at once and deliver the result later, with Claude working in between. That pattern is async tools. Both features are part of the Claude Messages API.